Until now, a 3D-printer maker has pasted whole manual chapters into its support agent's instructions. The developer would prefer that the agent query the company's own manual search when a question comes up. A custom tool fits. With Anthropic's `ant` CLI, it goes on `ant beta:agents create` (agents are a beta resource) as its own `--tool` flag:

```sh
ant beta:agents create \
  --name "Printer Support" \
  --model '{id: claude-sonnet-5-6}' \
  --tool '{type: custom, name: search_docs, description: Search the docs, input_schema: {type: object, properties: {query: {type: string}}}}'
```

The value holds four things: `type: custom`, a `name`, a `description`, and an `input_schema` describing the input, here an object with a string `query`. It is written in relaxed YAML with unquoted keys, and strict JSON is accepted too. `--tool` is repeatable, so each further use appends one more tool to the array.